It is late afternoon on deadline day, and an office manager at a landscaping firm has the bid package finished. The owner is on a job site and hasn't answered his texts. He is tempted to upload now and fix anything later.

According to the gotchas file of the grant-rfp-writer skill, in Anthropic's small-business plugin, that is a failure mode it calls "submitting without explicit approval." A grant or RFP (request for proposals) submission is a binding commitment with certifications attached. It obligates the organization on delivery, pricing and reporting, and it cannot be edited once the portal closes. The file's example of the bad move is completing the package and uploading it because the deadline is close. A near deadline does not stand in for approval under the skill, which waits for a yes before anything is submitted.